**Plan availability of custom connectors by URL**

Custom connectors, which connect Claude to a remote Model Context Protocol (MCP) server through the server's URL, are available on the Free, Pro, Max, Ultra, Team, and Enterprise plans. The Free plan has a limit of one custom connector. On Free, Pro, Max, and Ultra, you add custom connectors to your own account, while on Team and Enterprise an Owner adds them for the organization.